Promotional credits from the launch offer for Claude Security (beta, Claude Enterprise organizations, ending December 31, 2026) can be forfeited, and the offer itself can change. The Claude Help Center article on Claude Security sets out the offer and takes precedence in any conflict about it. The conditions for forfeiture and for changes are found in a second document that also applies, the Claude Promotional Credit Offer Terms, at https://www.anthropic.com/legal/promotion-credit-terms.